Suppose the only product matching one step of a shopping plan exceeds that step's budget share. It remains on the step and is flagged as over budget. Declaring a step a gap requires a search wide enough that it would have found the item, and calling a step covered requires a search within the same conversation that returned the item. These checks apply the empty-result and stated-constraint rules step by step, and they are Claude's instructions in `planning-goals`, a shopping agent skill in Anthropic's anthropics/commerce-agents repository.